**1280×720 as a default image size**

1280×720 is a safe default resolution for images sent to the Claude API, capping each one at about 1,200 tokens. The general rule is to downscale before sending, to the minimum resolution the task needs. In the Claude Cookbook's cost optimization example (August 9, 2026), a raw claim photo cost about 4,000 tokens, and a 4x downsample still let the guide's default Opus model answer whether a bumper was dented. This Python code uses Pillow to fit a photo within that size:

```python
from PIL import Image

photo = Image.open("assets/damage_photo.jpg")
thumb = photo.copy()
thumb.thumbnail((1280, 720))
```